Rejected requests remain possible after a customer leaves Enterprise Frontier Safeguards (EFS) on Claude Platform. A platform might assume that sending traffic through the workspace without EFS settles the matter, yet that workspace can refuse the customer's requests too when their approval has ended. For this reason the platform looks into how to serve customers without EFS ahead of rerouting anything, in the step named "Check for refusals".